An infrastructure engineer at an invoice-processing company automates workspace changes. His draft script attaches a bucket in one call and changes review settings in a later call, and it fills in only one storage field.

With the Admin API, Enterprise Frontier Safeguards (EFS) is turned on for an existing workspace in one request that both attaches the bucket and turns off Anthropic Human Review. Anthropic can refuse a bucket attachment while Human Review is on. That same request names the same bucket in both storage fields, whose spelling depends on the SDK language:

| Language | Field names |
| --- | --- |
| Default | `safeguards_storage`, `transcripts_storage` |
| Java, PHP | `safeguardsStorage`, `transcriptsStorage` |
| C#, Go | `SafeguardsStorage`, `TranscriptsStorage` |

The procedure excludes the Default Workspace, and EFS can't be turned on for a workspace on Legacy zero data retention (Legacy ZDR).